At a property-management startup, an engineer has written a tenant-support agent as a Markdown file and pushed it to the Claude API with the `ant` command-line tool. The output shows the agent as created, and she now wants it to do some work.

```bash
ant apply agents/tenant-support.md
```

```markdown
---
name: Tenant Support
model: claude-opus-5-6
---

You answer tenants' questions about repairs and rent dates.
```

`ant apply`, which requires CLI version 1.30.0 or later, creates and updates Claude API resources from files. Running the agent is a separate step: she starts a Managed Agents session. A session can be started from the `ant` CLI or from an SDK, so she can try the agent from her terminal and later run it from the company's application code. This holds after edits too, when a repeated `ant apply` updates the agent. Its ID is recorded in the lockfile, `claude-lock.json`.